**What Claude Code 2.1.333 skips, hides or refuses, by environment**

Several changes in Claude Code 2.1.333 leave something out, and each applies under its own condition in its own environment.

| Environment | What is left out | Condition |
|---|---|---|
| macOS | `~/Library/Containers` and `~/Library/Group Containers` | A search starts from above those folders |
| WSL (Windows Subsystem for Linux) | Servers in `claude mcp add-from-claude-desktop` | Values look like Windows paths or use unset variables |
| VS Code links | Prompts in `vscode://anthropic.claude-code/open` links | The prompt is over 5,000 characters |
| VS Code output log | Claude Code's debug lines after start-up | The log level is anything other than Debug |
| VS Code Cloud session list | A newly teleported session | Its local copy still exists |

The macOS rule covers Claude's `find` and `grep`, and also Grep and Glob in the desktop app's Code tab.

On WSL, the import reports what it omits. The command names each MCP (Model Context Protocol) server that it skips and says which config file it is importing from:

```bash
claude mcp add-from-claude-desktop
```

The VS Code rows differ in kind. An over-long prompt in a link is refused, while the debug lines and the teleported session are hidden from view. The Cloud tab received other changes in the same release: Remote Control sessions carry a label, a refused open gives its reason, and a failed open links to claude.ai.